Mireille runs a small translation practice and does all her research in Mozilla Firefox. She wondered whether an AI assistant could work with her browser instead of her pasting links back and forth. The Claude marketplace lists a plugin for this, called Firefox Control. Its listing sums it up in one line: "Control Mozilla Firefox: tabs, history and web content (privacy aware)". The three areas it names match what she handles every day: the tabs she has open, the pages she visited earlier, and the content of those pages. The "privacy aware" label is the listing's own description, and the listing goes on to say that access to webpage content needs her consent for each domain. She can start from the listing's "Add to Claude" link.